While debugging a search assistant built on the Claude API, an engineer at a publishing house prints the pieces her script cuts from a report. One piece ends with "signific" and the next begins with "ant". Further down, "Software Engineeri" closes one piece and "ng" opens another.

Her script performs size-based chunking, which divides text into strings of equal length for a RAG (Retrieval Augmented Generation) pipeline. What she sees are its known downsides. Words get cut off mid-sentence, chunks lose important context from the surrounding text, and section headers might be separated from their content. The method remains easy to implement and works with any document type, so she need not discard it. She can add overlap, so that each chunk includes some characters from its neighbors. If her reports are reliably formatted, she can instead split them on their headers.